**Why srt refuses to add headers to cleartext requests**

A header added to a plain-HTTP request would cross the network unencrypted, so the Anthropic Sandbox Runtime (srt) by default answers 403 and forwards nothing when a `filterRequest` allow decision includes `setHeaders` for a request received in cleartext. That covers absolute `https://` URIs sent to the proxy in cleartext too, which the callback sees as `scheme: 'http'`. Removing headers works in every case, and an allow that sets no headers goes through as usual. Turning on `network.allowPlaintextHeaderSet` permits setting headers on such requests.